Renaming a meeting, adjusting its privacy, placing it in a channel, sharing it or taking access away are management tasks that a user can ask Claude to carry out. Clipping a soundbite and importing a transcript that came from a different app belong to the same group of actions. Claude performs them on a user's meetings by way of the Fireflies connector in the Claude marketplace.